Someone pasted a secret into a shared chat channel, and Oren, a systems administrator, has only a terminal open. He wants one command that replaces the value signing his organization's event deliveries, without writing a program.

The Claude API can regenerate an organization webhook endpoint's signing secret through a curl POST with no body:

```bash
curl https://api.anthropic.com/v1/organizations/webhooks/$WEBHOOK_ENDPOINT_ID/regenerate_signing_secret \
    -X POST \
    -H 'Content-Length: 0' \
    -H 'anthropic-version: 2026-10-21' \
    -H 'anthropic-beta: webhooks-2026-10-07' \
    -H "Authorization: Bearer $ANTHROPIC_API_KEY"
```

Oren sets `WEBHOOK_ENDPOINT_ID` to the endpoint's ID and `ANTHROPIC_API_KEY` to his key. The `anthropic-beta` line is required, and omitting it yields `404`. The leaked secret stops working immediately, and the replacement arrives as `signing_secret` in this response only, so he should save it. The feature is in beta, must be turned on for his organization by Anthropic, and is not available to organizations with HIPAA readiness enabled.